**The workspace as the boundary around vaults**

A workspace is the boundary for vault access in Claude Managed Agents (beta): whoever can start sessions in it can reference its vaults. Workloads with different trust levels therefore need their vaults in separate workspaces. Each workload should also be limited to a single workspace, through a Workload Identity Federation rule enabled only there where possible, and otherwise through an API key scoped to it.